Session logs from a theme editor for bloggers show a habit. A user writes "change the header," then "no, on mobile," then "keep the logo," then "it should stay visible while scrolling." The developer sees token counts climb across these exchanges with Claude Sonnet 5.

Ambiguous or underspecified coding tasks delivered progressively over several user turns tend to reduce token efficiency on Claude Sonnet 5, and sometimes performance as well. A clear, accurate, well-specified description given upfront can help maximize autonomy and intelligence while minimizing extra token usage after user turns. The editor could collect the details in a short form and send them as one first message:

```text
On mobile only, make the header stay visible while scrolling so readers can reach the menu. Keep the logo and leave the desktop layout unchanged.
```